An agency builds Claude assistants for wedding venues and inherits whatever stack each venue runs. Its lead developer is estimating a new job and wants to know when someone will have to type out tool definitions by hand.

A raw Claude API tool definition is a JSON object with `name`, `description` and `input_schema`. Three situations call for writing it manually:

1. The project takes the manual tool-use approach instead of the SDK's Tool Runner (beta).
2. The SDK in use has no tool runner support.
3. The code is PHP and uses `BetaRunnableTool`, which pairs a run closure with a hand-written schema.

The PHP case is easy to overlook, so a PHP venue site needs time budgeted for schemas. By contrast, the Tool Runner generates schemas from Python function signatures, TypeScript Zod schemas, annotated Java classes, Go `jsonschema` struct tags, or Ruby `BaseTool` subclasses.